Drafting and sending an email, organizing a mailbox, moving messages to Deleted Items, managing calendar events, and inviting attendees are all things Claude can do in a private Outlook account, along with searching its mail and calendar. For that same person's OneDrive, search includes shared items they have added, and files can be created, updated, moved, renamed, or deleted. All of this comes from connecting a personal Microsoft account to the Microsoft 365 connector, an option on Free, Pro, Max, and Ultra plans.